Can't call the API, but still need to check which of your customers ("end customers") qualify for zero data retention (ZDR) with Claude? Ask your Anthropic account team to send the file, and ask for the ID of that version too. If you can use the API, fetch the file whenever there is a version you don't have, once per version and not once per end customer. Companies on a cloud platform make these beta calls from their Claude API organization, since no other platform accepts requests for the ZDR eligibility list.